**Reference: The Nine Tools of the Quo Plugin for Claude**

The Quo plugin, available through the Claude marketplace, connects Claude to the Quo phone system. Once connected, Claude has access to customer conversations across calls, text messages, and contacts. The plugin's tagline is "Surface call insights and missed opportunities."

The plugin provides nine tools. Grouped by the verb that begins each name, they are:

| Verb | Tools |
|---|---|
| send | `send-message` |
| create | `create-contact` |
| update | `update-contact` |
| fetch | `fetch-call-transcripts`, `fetch-messages` |
| list | `list-users`, `list-inboxes`, `list-contacts` |
| get | `get-contact` |

The names line up with the three kinds of conversation data. Calls appear in `fetch-call-transcripts`. Messages appear in `fetch-messages` and `send-message`. Contacts appear in four tool names, more than any other subject: `create-contact`, `update-contact`, `list-contacts`, and `get-contact`. The two remaining tools, `list-users` and `list-inboxes`, refer to users and inboxes.

Quo's listing also states what Claude can do with the conversations: search them, analyze them, and summarize them to surface insights. It offers three sample questions that this work can address: "Why are we losing deals?", "What do customers love about our service?" and "What complaints show up most often?"